Accuracy degraded significantly and consistently when images went over the API's size limits, Anthropic reported on May 13, 2026 in its computer use guidance for the Claude 4.6 family and Claude Opus 4.7. Its fix is to downscale every screenshot to fit the limits before sending, a change it values above almost any other optimization. Anthropic traces the problem to what it calls the primary cause of click inaccuracy at high resolutions: a mismatch between the specified coordinate space and the image the model actually sees.